Two seeded messages with 60 file-sourced documents each would be rejected when creating a Claude Managed Agents (beta) session, even though neither message reaches 100. Together they total 120, and the ceiling of 100 file-sourced `document` content blocks is counted across every event in the request, producing status 400. An oversized request fails differently, with status 413 for a body over 32 MB. The list being counted is `initial_events`.